Once Zoom meetings have been flattened into simple objects, two steps remain to get a file for a BI (business intelligence) tool: turn the objects into CSV text and save that text to disk.

```javascript
const parser = new Parser();
const csv = parser.parse(flatMeetings);
fs.writeFileSync(outputPath, csv);
```

The write uses Node's `fs` module and targets `outputPath`, the third argument of `exportMeetingsToCSV`. In the Usage Reporting & Analytics guide of the Zoom plugin for Claude, the `Parser` doing the conversion comes from `require('json2csv')`, the `json2csv` package.